Homeowners keep one chat open for months in a renovation-tracking app. After someone updates the phone app, or the team polishes the prompt template, old chats on Claude Opus 5.5 lose their reasoning, because the server builds the system prompt from whatever template is current.

Opus 5.5 has preserved thinking on the Claude API: a `thinking` block's `signature` records the `system` prompt, tools and earlier messages, and a mismatch drops the reasoning or fails the request.

Render the prompt once when the conversation starts and store those bytes with it. Every later request sends the stored bytes, across restarts, deploys, template updates and client versions, and mid-conversation changes travel as appended messages. Only three boundaries call for a new render: a new conversation, a reset the user invokes, and a request after compaction that sends no thinking blocks.